**Where a `memstore_` ID goes in an Amazon Bedrock request**

An identifier such as `memstore_01Wf3kQ8tZxB2mVr7HcJ4aNd` carries the `memstore_` prefix that marks a Managed Agents memory store, which is a named container for agent memories. To fetch that store on Amazon Bedrock, the caller puts the identifier at the end of the URL of the beta Retrieve a Memory Store endpoint. The path has a single variable slot, it takes a string, and its name is `memory_store_id`.

```
GET /anthropic/v1/memory_stores/{memory_store_id}
```